**status plus is_error: false gives a 400**

*I set `status` on a `tool_result` for async tools in the Claude Messages API. The block also has `is_error: false`, which I figured was harmless. It's rejected anyway.*

Having both fields on one block is what causes "`status` and `is_error` cannot be sent together", and `is_error: false` counts as sending the field. Keep `status` and delete `is_error`. To report a failure, set `status` to `"failed"`:

```json
{
  "type": "tool_result",
  "tool_use_id": "<id of the call>",
  "status": "failed",
  "content": "The build stopped: missing dependency."
}
```

If you never wrote `is_error` yourself, check whether an SDK helper adds it. When it does, construct the `tool_result` block on your own without that helper.